Two weeks ago, a language-learning app put its daily vocabulary-quiz generator on hold while the word database was migrated. The developer now hesitates to switch it back on, fearing that fourteen overdue quizzes will land on learners at once.

The generator is a scheduled deployment in Claude Managed Agents (beta), an agent run on a recurring cron schedule, and UnpauseDeployment brings it back without that flood:

```
POST /v1/deployments/{deployment_id}/unpause
anthropic-beta: managed-agents-2026-04-01
```

The deployment resumes from the next scheduled occurrence. There is no backfill, so the fourteen occurrences that fell inside the pause are skipped rather than replayed. If the team wants a quiz sooner than the next occurrence, `POST /v1/deployments/{deployment_id}/run` triggers a manual run immediately. Python and TypeScript developers can unpause with `client.beta.deployments.unpause`, which adds the beta header itself.